**I've shipped a few backend OAuth integrations without PKCE. For Zoom, I assume it's only mandatory when the app runs on the user's side, like a mobile app?**

That matches the PKCE guide in the Zoom plugin from anthropics/knowledge-work-plugins. It splits OAuth clients into two types. Public clients run client-side and cannot store secrets, so PKCE (Proof Key for Code Exchange) is required for them; the guide's examples are mobile apps, single-page apps (SPAs) and desktop apps. Confidential clients run server-side and can store secrets, so PKCE is optional there. Backend servers and traditional web apps fall in that second group, which is why your earlier integrations could skip it.